**Describing where plugins come from**

Hannah is a platform engineer at a media company that keeps its internal Claude Code plugins in a GitHub repository. Drafting policy, she wants to know which settings take a description of where a plugin catalog lives.

Claude Code calls such a catalog a marketplace and identifies its location with a `source` value. Three settings keys accept these values: `extraKnownMarketplaces`, `strictKnownMarketplaces`, and `blockedMarketplaces`. The first registers a marketplace on each machine, so Hannah starts there in managed settings, the policy every machine in the organization reads:

```json
{
  "extraKnownMarketplaces": {
    "stable-tools": {
      "source": { "source": "github", "repo": "your-org/stable-tools" },
      "autoUpdate": true
    }
  }
}
```

Here the `source` points at a GitHub repository. To have plugins from it installed and enabled, she also sets `enabledPlugins` in the same managed settings.